**Is there a recommended sequence for a Claude Fable 5.2 migration?**

*My manager wants a migration plan for Claude Fable 5.2 by Friday. I have a pile of to-dos in no particular order. What comes first and what comes last?*

Plan four steps, in this order:

1. Sweep effort levels. Effort controls how much the model thinks and how many tokens it uses. Set `effort` to `high` explicitly, then run your evals at `medium` and `xhigh` too.
2. Read the system prompts, skills, agent files, memory files, notes, and harness text you carry over. Remove or test anything designed for earlier models.
3. Run your longest agentic tasks and record problem behaviors, such as early stopping or unneeded approval requests.
4. Fix each observed behavior one at a time, measuring the effect and token cost on your own tasks.